**One of my MCP tools can only run asynchronously. What should the server send when the caller doesn't support tasks?**

Send an error. Under SEP-2663 (created 2026-04-27), when a server cannot service a request without returning `CreateTaskResult` (the pollable task handle) and the client did not declare the Tasks extension, the server MUST respond with code `-32021`, Missing Required Client Capability, and indicate which extension is required:

```json
{
  "jsonrpc": "2.0",
  "id": 1,
  "error": {
    "code": -32021,
    "message": "Missing required client capability",
    "data": {
      "requiredCapabilities": {
        "extensions": {
          "io.modelcontextprotocol/tasks": {}
        }
      }
    }
  }
}
```

The `message` text here is only an example and is non-normative. SEP-2663 records the design as accepted; the current MCP specification is authoritative.